**Which Claude Code diagnostic command answers which question**

Claude Code has a dedicated in-session command for each category of configuration. Choose by the question you need answered.

**"Where are my memory files?"** Use `/memory`. It lists their locations for user and project scopes and offers to open each one in an editor. Saved memories and the auto memory toggle are also reached there.

**"Is my skill available?"** Use `/skills` when the skill comes from a project, user or plugin source. Bundled skills aren't listed by `/skills`; to see those, read the skills section of `/context`, the command that shows what occupies the context window.

**"Did my hook register?"** `/hooks` displays the active hook configurations.

**"Is my MCP server up?"** `/mcp` reports connected MCP servers along with their status.

**"What is allowed or denied right now?"** `/permissions` gives the resolved allow and deny rules currently in effect.

**"Which settings sources apply?"** `/status` names the active ones and says whether managed settings are in effect.

**"Is anything wrong with my setup in general?"** Run `/doctor`. This checkup examines installation health, invalid settings files, unused extensions, subagents that share a name in the same directory, and checked-in `CLAUDE.md` content that Claude could derive from the codebase. Fixes are proposed, and you are asked before any is applied.

**"Can Claude investigate this for me?"** Run `/debug [issue]`, where the issue is a description of the problem. The command switches on debug logging for the session and prompts Claude to diagnose the problem from the log output and the settings paths.